**The response says I have `api:admin`, yet listing chats on the Compliance API is refused. Can I just add the missing scope to this key?**

```json
{
  "error": {
    "type": "permission_error",
    "message": "Missing required scopes. Got: ['api:admin', 'read:compliance_activities'] Needed one of: ['read:compliance_user_data', 'read:org_audit']"
  }
}
```

No, the fix is a different key type. That 403 body is what a Console Admin API key receives when it lists chats. Content and directory endpoints require scopes that only a Compliance Access Key created in claude.ai can carry, and each 403 names the scope its endpoint family needs. For chats, get a Compliance Access Key with `read:compliance_user_data`. Organization, role, group, and effective-settings endpoints need `read:compliance_org_data`. Standalone Claude Console organizations (no parent) can't create this key.